**The `memory_id` filter on ListMemoryVersions**

`memory_id` restricts ListMemoryVersions, in the Claude Managed Agents beta, to the snapshots of a single memory. A memory is one text document in a memory store, identified by a `mem_...` ID, and each of its changes is stored as an immutable memory version. The filter is applied to this request:

```http
GET /v1/memory_stores/{memory_store_id}/memory_versions
anthropic-beta: agent-memory-2026-07-22
```

Ordering is newest-first, so the first entry returned is that memory's latest change and older ones follow. The request also needs an API key and an `anthropic-version` header.